**Starting Claude Code with none of your own configuration**

When `claude --safe-mode` doesn't make a problem go away, or you distrust your settings, check whether the problem follows you into a session free of your user and project configuration. That session isn't entirely bare, since managed settings remain in force and a claude.ai login still loads connectors. Work from an empty directory and change two things. Replace `~/.claude` with a fresh directory through `CLAUDE_CONFIG_DIR`, and drop project files like `.claude/settings.json`, `CLAUDE.md`, and `.mcp.json` with `--setting-sources user`. In Bash or Zsh:

```bash
CLAUDE_CONFIG_DIR=~/claude-clean/config claude --setting-sources user
```